**Project coordinator** is the setting at **Organization settings > Projects** that a Team or Enterprise organization turns off to disable Projects, the public beta Claude Code feature where Claude coordinates tasks as threads. With it off, members can't send messages or start threads. They can still open, read, pause, archive, and delete their projects. The message box is replaced by a message such as "Project coordinator is off for your organization. Ask your admin to turn it on."